CRED is a fintech platform in India that serves over 15 million users across the country. Its customers use it to manage credit cards, track credit scores and monitor their financial activity, and they earn rewards for making payments on time. Anthropic's customer story on CRED lists it as a large software company in the Asia Pacific region that uses the Claude Platform in its software development work.